Holding a list of outbound addresses from the network team, a developer at a moving company wonders whether to paste them into the relay's permitted-address setting to get the crew-scheduling agent working.

Those addresses belong to a separate leg of the trip. A stack for MCP tunnels on Claude Platform (research preview) has a cloudflared-to-edge hop, where the cloudflared container connects outbound to the tunnel edge. Its egress range is given in the tunnel's network requirements. Upstream IP validation governs another hop: the IPv4-only connection from the proxy to the upstream MCP server.

The `upstream.allowed_ips` setting is therefore about where the crew-scheduling server itself resolves. By default the proxy dials `10.0.0.0/8`, `172.16.0.0/12` and `192.168.0.0/16`. If the tunnel won't connect at all, start with the cloudflared logs instead.